`**/traces/` is the `.gitignore` pattern that keeps transcripts out of the recommended commit of an eval built with `/claude-api build-eval`, a workflow of the claude-api skill. It matches the `traces/` directory under `.claude/hillclimb/<flow>/`, where the eval's transcripts are stored.

```gitignore
**/traces/
```

The one reason to commit `traces/` anyway is that the user wants the transcripts in the repo as evidence in their own right. The option "Commit the eval and transcripts" covers that case.